Source-type restrictions in Claude's PDF support affect four platforms:

| Platform | Restriction |
| --- | --- |
| Amazon Bedrock | Base64 sources only |
| Amazon Bedrock (bedrock-runtime) | Base64 sources only |
| Claude Models on Google Cloud (Google managed) | Base64 sources only |
| Microsoft Foundry | `file_id` sources need a Hosted on Anthropic deployment |

A base64 source carries the encoded PDF inside the request, while a `file_id` source points to a file uploaded with the Files API. The feature is stable on all four.